**What /demand-intake says about settlement markers**

The `/demand-intake` skill in Anthropic's claude-for-legal repository takes the position that settlement-communication protection "attaches from conduct and context, not merely from labeling." It calls the settlement-communication marker, the label placed on a demand letter, "a belt-and-suspenders choice." When the intake concludes that a letter should be protected, the draft will include the marker and will also be structured so that its substance, a discussion of compromise, supports that posture.